**Is there an event for retagging a cloud session, and does it include the new value?**

*Claude Enterprise, Compliance API.*

There is an event, without the value. The Activity Feed records `ccr_session_tags_updated` when a remote session's tags change. Rely on it, because polling the remote session list by `updated_at` can miss a tag change.

It has three limits:

* It names the changed tag keys by ID only. Neither the key's text nor any value appears. Current tags are in `session.tags` in the session's transcript response.
* A session moving into or out of a project doesn't record it.
* For a session that a chat continues in, a tag change records `claude_chat_tags_updated` instead.